**Decision guide: a throttled Zoom Team Chat integration**

Throttling happens when a service slows or rejects requests because a client has passed its rate limit, the ceiling on requests over a span of time. The team-chat skill of the partner-built Zoom plugin for Claude, kept in Anthropic's `knowledge-work-plugins` repository on GitHub, has a rate-limits reference that recommends three remedies for a throttled integration. The questions below match each remedy to a pattern in the integration's behavior.

*Does the integration fetch the same list again and again?* The reference says to "avoid calling list endpoints repeatedly (cache results)". A list endpoint returns a collection of items. Caching means keeping its response and reading from that saved copy instead of making the call again.

*Is work being handled one piece at a time?* Here the recommendation is to "batch work where possible". Batching groups several pieces of work together. The qualifier "where possible" is part of the advice, so the remedy applies only to work that can be grouped.

*What happens after a throttled request?* The reference's wording is "add retries with exponential backoff". A retry sends the request again, and exponential backoff multiplies the pause between successive attempts, so each wait is longer than the one before.

*Can one limit be assumed for the whole integration?* It cannot, because the same reference states that Zoom rate limits vary by endpoint and by account. What one endpoint allows may differ from what another allows, and the limits that apply to one account may not be those of a second account.